**Q: I've been using the TRES Finance plugin in Claude Code for a few weeks and have a pile of notes, some complaints and some praise. Is there a built-in way to get them to the team?**

Yes. The TRES Finance plugin includes a skill named `tres-request-skill-update`, which guides you through submitting clear, actionable feedback. The feedback can concern the plugin as a whole, any of its skills, or the TRES MCP, whose tools the plugin's skills call. It accepts bug reports, feature requests, skill improvements, ideas for new skills, MCP issues and workflow friction, and it also takes positive feedback about what is working well, so both your complaints and your praise are in scope.